IP Legal is a plugin for intellectual property (IP) practice, listed in the Claude marketplace at claude.com/marketplace/plugins/ip-legal. According to its listing, it runs first-pass trademark clearance and freedom-to-operate triage, and it screens invention disclosures for initial patentability. It also drafts and triages cease-and-desist letters and DMCA takedowns, covering both the sending and the responding side. The plugin's remaining tasks are checking open source compliance, reviewing IP clauses, and tracking registrations and renewal deadlines.